**Questions and answers: can my project use the Claude SDK tool runner?**

*What exactly is the tool runner?*
It is a helper built into Anthropic's client SDKs, currently in beta. It takes over the agentic loop, the repeated exchange in which Claude asks for a tool, the tool runs and its result goes back to Claude. It also covers error wrapping and type safety, so you write no code of your own to shuttle tool calls, tool results and conversation history around.

*My backend is in Go. Do I have to switch to Python?*
No. Seven SDKs include the tool runner, and Go is one of them. The other six are Python, TypeScript, C#, Java, PHP and Ruby.

*We reach Claude through a cloud provider instead of the Claude API. Does that rule it out?*
The tool runner has beta status on the Claude API and also on Microsoft Foundry, Claude Platform on AWS, Amazon Bedrock, Amazon Bedrock (bedrock-runtime), and Claude Models on Google Cloud in its Anthropic managed and Google managed forms.

*Which model IDs does the beta support?*
There are twenty, grouped here by name:

- Opus: `claude-opus-5-6`, `claude-opus-5-5`, `claude-opus-5`, `claude-opus-4-8`, `claude-opus-4-7`, `claude-opus-4-6`, `claude-opus-4-5-20251101`
- Sonnet: `claude-sonnet-5-6`, `claude-sonnet-5-5`, `claude-sonnet-5`, `claude-sonnet-4-6`
- Haiku: `claude-haiku-5-5`, `claude-haiku-4-5-20251001`
- Fable: `claude-fable-5-2`, `claude-fable-5-1`, `claude-fable-5`
- Mythos: `claude-mythos-5-2`, `claude-mythos-5-1`, `claude-mythos-5`, `claude-mythos-preview`

Two of these IDs end in a date, `claude-haiku-4-5-20251001` and `claude-opus-4-5-20251101`. The remaining eighteen do not.